**Q: My Claude Managed Agents session emits `agent.thinking` events, yet I never enabled any reasoning. Did I misconfigure something?**

Nothing is misconfigured. In Managed Agents, thinking (Claude working through a problem before it answers) is always on, on all models. Managed Agents sets the thinking configuration for you, which is why an agent definition has no `thinking` field to enable, change or disable.

The `agent.thinking` event is the session event that reports thinking, and it carries no text. To influence how much the agent thinks, set effort on the agent's model. The Messages API works differently: there the developer controls the `thinking` field, and `{"type": "disabled"}` turns thinking off on models that accept that value.